Three seconds is how long Zoom expects to wait for a 200 response to a Team Chat webhook, as stated by the partner-built Zoom plugin in Anthropic's knowledge-work-plugins repository. A handler that blocks on slow work risks missing that window, as in this pattern that the plugin's webhook guide marks as bad:

```javascript
app.post('/webhook', async (req, res) => {
  await slowLLMCall();  // May timeout!
  res.status(200).json({ success: true });
});
```

The fix is to check the signature, send `res.status(200).json({ success: true })` immediately, and process the event asynchronously afterward. The guide files this advice under "Respond Quickly".